**`next_page_token`, `page_number` and `page_size` in the Zoom REST API**

`next_page_token` is one of two pagination styles that the Zoom plugin's REST API troubleshooting guide, `common-issues.md`, lists for Zoom endpoints. Pagination is the splitting of a long result list into pages that are fetched separately. According to the guide, some endpoints use `next_page_token`, while others use `page_number` together with `page_size`. The Zoom plugin is a partner-built Claude plugin for planning, building and debugging Zoom integrations, published in Anthropic's knowledge-work-plugins repository on GitHub.